The `user.message` event in a Claude Managed Agents session with async tools (beta, header `managed-agents-2026-04-01`) delivers text to the agent, but it doesn't settle tool calls. It doesn't allow a call and it doesn't deny one. It also doesn't close a call or end a script, with one exception: after some stops, a message can have that closing effect. Outside those cases, the calls and scripts that were open before the message arrived are not closed by it.